`excludedCommands` is a key in Claude Code's `sandbox` settings object. Commands that match one of its entries can run unsandboxed, which lets them reach the same files, credentials, and hosts as the developer. The origin of the entry makes no difference between administrator and developer: developers can add entries on top of the ones in managed settings, and matching commands can then run outside the limits of the organization's Bash sandboxing policy.